In a Retrieval Augmented Generation (RAG) flow built over a financial report, the report has already been divided into smaller pieces called chunks. When a user asks "What risks does this company face?", the application searches through those chunks and finds the one about "Risk Factors". That section alone goes into the prompt to Claude, and the rest of the report stays out.